**Preflight card: before you paste a KMS key ARN into Claude**

Use this card when an AWS KMS key is ready and you are about to add it as a customer-managed encryption key (CMEK). If the Claude Console sidebar shows **Account managed by AWS**, stop here, because Claude Platform on AWS has its own CMEK setup.

**1. Find the right page for your product.**

| | Claude Platform | Claude Enterprise |
|---|---|---|
| Site | Claude Console | claude.ai |
| Page | Data retention | **Data and privacy**, under **Organization settings** |
| Look for | **Encryption keys** | **Encryption keys** |
| Link | https://platform.claude.com/data-controls/retention#encryption-keys | https://claude.ai/admin-settings/data-privacy-controls |
| Role | Organization Admin | Owner or Primary Owner |

**2. Choose between clicking and scripting.**
On Claude Platform you have a second route. The Admin API can stand in for the Console when you want adding and attaching the key to run from a script.

**3. Keep the key policy open.**
On both products, the dialog that takes the ARN also shows **Organization ID for the key policy**. Search the AWS KMS key policy for that ID and confirm that it's present before you submit the ARN. The person who created the key in AWS may be someone else, so ask for the policy text along with the ARN.

**4. Know which click is final.**
Adding the key on Claude Enterprise can't be undone. On Claude Platform, the same is true of attaching it to a workspace. Neither product lets you remove or replace the key afterward, and Anthropic can't recover the protected data if the key is deleted.